An async chat backend for a language-learning game started failing right after its `anthropic` Python SDK dependency moved from 0.x to 1.x. The variable that should hold Claude's reply now holds a coroutine, and reading its content breaks. The code makes its call through `.with_raw_response`, the accessor that returns the HTTP response object rather than just the message.

On async clients in 1.x, that accessor returns an `AsyncAPIResponse`, and every method that reads the body is a coroutine: `parse()`, `json()`, `text()` and `read()`. Each one needs an `await`.

```python
raw = await client.messages.with_raw_response.create(...)

# 0.x
message = raw.parse()

# 1.x, async client
message = await raw.parse()
```

The team's nightly batch script uses the sync client. There the result is an `APIResponse`, and `raw.parse()` is written exactly as it was in 0.x, with no `await`.